Create the `/workspace` directory and set `ANTHROPIC_ENVIRONMENT_KEY` and `ANTHROPIC_ENVIRONMENT_ID` before launching this Python worker for self-hosted Claude Managed Agents (beta). It leaves at least 10 seconds between memory store syncs and records the deletions it would have made without applying them. Handlers for `SIGINT` and `SIGTERM` cancel the task wrapping `worker.run()`. The class doing the work is `EnvironmentWorker`, from `anthropic.lib.environments`.

```python
import asyncio
import contextlib
import os
import signal
from anthropic import AsyncAnthropic
from anthropic.lib.environments import EnvironmentWorker


async def main() -> None:
    environment_id = os.environ["ANTHROPIC_ENVIRONMENT_ID"]
    environment_key = os.environ["ANTHROPIC_ENVIRONMENT_KEY"]
    async with AsyncAnthropic(auth_token=environment_key) as client:
        worker = EnvironmentWorker(
            client,
            environment_id=environment_id,
            environment_key=environment_key,
            workdir="/workspace",
            memory_sync_interval=10,
            memory_sync_deletions="log_only",
        )
        task = asyncio.create_task(worker.run())
        loop = asyncio.get_running_loop()
        for signum in (signal.SIGINT, signal.SIGTERM):
            loop.add_signal_handler(signum, task.cancel)
        with contextlib.suppress(asyncio.CancelledError):
            await task


asyncio.run(main())
```